**No sign-in dialog shown: can the user still connect to my connector?**

Yes. Whenever Claude doesn't show the **How do you want to sign in?** dialog box, people connect to your MCP connector through your login page as usual. Only the **Continue with Claude** choice in Claude's dialog box is missing.

Several situations lead there. The Claude mobile apps never show the dialog box, on any plan. On the Enterprise plan it appears only on your connector's test page, and on the Team plan it doesn't appear when an Owner adds the connector for the organization. Your own login page therefore stays part of the connection path after you add sign-in with Claude, a beta option for remote connectors with a Verified directory listing.